**Q: Got the agent-sdk-workshop customer-support agent running. What should I type to test it?**

The customer-support breakout in Anthropic's agent-sdk-workshop suggests four test prompts:

- "Work through all open tickets in priority order."
- "Triage T-1050. The customer sounds angry — be careful."
- "Is T-1048 something I can fix or does it need engineering?"
- "Draft a reply to T-1049 that's friendly but takes under 10 seconds to read."

The first covers the whole queue of four mock tickets. The second targets the billing complaint that looks like a duplicate charge but might not be. The third asks for a resolve-or-escalate call on the Enterprise SSO problem, and the fourth tests short reply drafting on the simple self-serve question.